**Operating software that only has a graphical interface**

*We have an old inventory program with no API at all, just windows and buttons. Can Claude work it?*

The computer use tool on the Claude API is built for operating a desktop environment. It takes screenshots and controls the mouse and keyboard, which is how Claude sees the program's windows and acts on them.

Plan for the execution side. Computer use is an Anthropic-schema client tool: Anthropic publishes the schema and trains Claude on it, but your application carries out each call. When Claude returns a `tool_use` block asking for a screenshot or a mouse or keyboard action, your code performs it on the desktop and reports back in a `tool_result` block.